**Q: What does /call-summary do in Cowork?**

/call-summary is one of the voice-of-customer skills that ship with the Sales plugin for Claude Cowork. It works across a whole folder of call transcripts: it reads the batch and clusters what customers said into named themes, each with a count and quotes. A sales team might run it on a quarter's calls to see which topics came up most and what customers actually said about them. To use it, add the Sales plugin and run /call-summary. If an admin manages plugins at your company, the plugin may not be available to you yet, and in that case a plain prompt asking Cowork to cluster the transcripts into themes works without it.